**Command for a cloud session's transcript link**

This command prints the transcript URL of a Claude Code cloud session:

```bash
echo "https://claude.ai/code/${CLAUDE_CODE_REMOTE_SESSION_ID/#cse_/session_}"
```

It takes the session ID from `CLAUDE_CODE_REMOTE_SESSION_ID` and converts the `cse_` prefix to the `session_` prefix that the URL expects. Have Claude run it and use the output when the link belongs in something other than a commit or PR, such as a Slack message Claude posts or a report file it writes.